**We're about to self-host Claude Code cloud sessions. How does the runner get our repos, and whose git credentials does it use?**

Yours. A runner in a Claude Code self-hosted environment (public beta, Team and Enterprise plans) is the process you deploy to execute sessions, and it clones from and pushes to your git host over HTTPS or SSH. It authenticates with credentials that your deployment provides. Credentials minted per session are one of the available options.

There is one alternative route. If you use the Anthropic git proxy, git traffic for repositories hosted on github.com goes through `api.anthropic.com` instead of straight to the git host.